**`tasks/get` on the client side**

`tasks/get` is the request a Model Context Protocol client uses to poll a task under the MCP Tasks extension. The client passes the `taskId` that the server returned when it created the task, and it respects `pollIntervalMs`, the server's suggested polling interval. Polling continues until the task reaches a terminal status: `completed`, `failed`, or `cancelled`.